**Cache reads without any breakpoint on the request**

*Some of my continue requests carry no `cache_control` at all, yet part of the conversation still comes from the cache. I take that as proof that per-turn breakpoints are unnecessary on Claude message threads. Correct?*

That conclusion doesn't hold. On a message thread (beta, header `message-threads-2026-08-12`), a request with no breakpoint might still read part of the conversation from the cache, which explains what you see. Writing is a different matter. A `cache_control` breakpoint on the last block of a request's `messages` writes the cache on that request. To get each new turn cached, send a breakpoint on every request. A top-level `cache_control`, sent with the same value on every request of the thread, does this: the API applies it to the last cacheable block of `messages`.